**Q: Outtake talks about a "blastbox" for its agent. What is it, and does every agent need one?**

The term comes from Jack Hayford, engineering lead for Outtake's agent platform. Outtake gave its Claude-based Recon Agent a file system and bash and sends it into adversarial environments, so Hayford said the most important problem to solve was building "a sort of blastbox," where you try to hide the agent from sensitive internals without actually hindering it. The approach assumes the agent might get hijacked and engineers the surrounding system to contain the damage. Not every agent needs one. Anthropic's July 22, 2026 article notes that security looks different from agent to agent depending on purpose, and that not all agents are blastbox candidates.